**The `offline_access` scope in Claude apps gateway**

`offline_access` is one of the default OpenID Connect scopes of Claude apps gateway, whose default list is `openid profile email offline_access`. Silent renewal of developer sessions depends on it. The `oidc.scopes` key in `gateway.yaml` overrides the default list, and an override that leaves out `offline_access` results in sessions that no longer renew silently. The fix is to add `offline_access` back to `oidc.scopes`, provided your identity provider supports that scope.